A biology teacher has received his tiered Word worksheets and now explicitly asks for a slide deck to project during the same lesson, something the bundled renderer cannot express.

The `k12-lesson-differentiation` skill (anthropics/k12-teacher-skills) allows one exception on its Word path. Only if the user explicitly asks for an artifact or layout beyond the bundled renderer, such as a different document type, a landscape poster or a slide deck, does Claude write generation code from scratch for that artifact. The content is still sourced from the same `differentiation.json`, especially its `shared` block of content used across documents, so the deck stays consistent with the plan and worksheets. The skill has Claude tell the user that this path is slower. The fallback applies to the Word path alone, and on the canvas such artifacts are simply more artboards.